**Moving `cache_control` forward: what happens to earlier cached blocks (Claude Messages API)**

`cache_control`, the prompt caching marker in the Claude Messages API, can advance to the newest message each turn without discarding earlier cache entries. For a follow-up message, the system automatically finds and uses the longest previously cached sequence of blocks. Blocks that carried the marker on a prior turn no longer carry it, yet a request arriving within 5 minutes still reads them from the cache. That read also refreshes their lifetime.